`search_docs` is a tool name that the Claude Platform docs MCP server uses, but the name alone does not show where a tool comes from. Other MCP servers can expose a tool with exactly the same name, and such a tool is not part of the Claude Platform docs server. The deciding detail is the server's name: it must contain `claude-platform`. A `search_docs` tool whose server name lacks that string belongs to something else.